**An automated code checker that gets refused now and then**

Picture a pipeline that sends generated programs to Claude Fable 5.1 with the prompt "Does this program compile without errors?" and occasionally receives `stop_reason: "refusal"` on harmless code. The question's wording may be contributing. Rewriting the template to "Are there any bugs in this program?" avoids one of three situations that make the model's safety classifiers more likely to misfire. That situation is known as compile-check phrasing. The other two are lesser-known programming languages and base64 in tool output.